**Single cell, Pathways and Omics datasets plugins**

Single cell is a Claude Science plugin that combines and annotates cells with scvi-tools, and it also covers CZ CELLxGENE CellGuide and GTEx Portal. Pathways covers Complex Portal, IntAct, Reactome, and STRING. Omics datasets covers ArrayExpress, GEO, MetaboLights, MGnify, and PRIDE. All three plugins come in the **Claude Science: Life sciences** set, part of Claude Science in Claude.